**New to this. What does a `.mcp.json` for Claude Code actually look like inside?**

It has one top-level key, `mcpServers`, holding each MCP (Model Context Protocol) server under a name. Place the file in your project root. This example defines a hosted server and a local one:

```json
{
  "mcpServers": {
    "claude-code-docs": {
      "type": "http",
      "url": "https://code.claude.com/docs/mcp"
    },
    "playwright": {
      "type": "stdio",
      "command": "npx",
      "args": ["-y", "@playwright/mcp@latest"]
    }
  }
}
```

The fields depend on the server type. An HTTP server is reached over the network, and `url` is the endpoint Claude Code connects to. A stdio server is a program on your machine, and `command` with `args` tells Claude Code what to run.